**Q: I build agents, and I'm curious why Anthropic's Shopify case study cares about 100 ms per tool call in Sidekick. Why would such a small saving matter?**

It matters because one answer can involve several calls. When a merchant's question requires multiple pieces of information, Sidekick, Shopify's Claude-powered commerce assistant, orchestrates tool calls, which are requests to fetch information or carry out a step. Some run in parallel and others in sequence. Anthropic's case study says each of those calls benefits from Google Cloud's reduced latency, or delay. In its words, "Every hundred milliseconds saved per tool call compounds into natural, flowing conversations that keep merchants productive."